**Session resources in Claude Managed Agents: kinds, limits and timing**

A *resource* is something attached to a Managed Agents session for the agent to work with. Three kinds exist. Files are referenced by a `file_id` obtained from the Files API. GitHub repositories supply code. Memory stores, declared with `type: "memory_store"`, are the kind that provides persistent memory across sessions.

Each session has ceilings on what it can attach:

| Kind | Per-session allowance |
| --- | --- |
| File resources | at most 999 |
| Memory stores | at most 8 |
| GitHub repositories | more than one is supported |

Resources are listed when the session is created. In TypeScript, attaching one uploaded file looks like this:

```ts
const session = await client.beta.sessions.create({
  agent: agent.id,
  environment_id: envId,
  resources: [
    { type: "file", file_id: file.id, mount_path: "/data.csv" }
  ],
});
```

Two different timings meet in this call. Resolution is immediate: the platform resolves the resources during creation, so if `file.id` is bad, or an attached repository is unreachable, the problem appears here and not partway through the agent's run. Provisioning is deferred: creating the session does not by itself start work or bring up the *sandbox*, the container where tools execute.

The example passes no `initial_events`, the field used to seed a session at creation. Such a session is merely registered. Its sandbox comes up afterwards, at the moment the session first has need of it. When the call above returns successfully, the file reference has been resolved, yet no sandbox has been provisioned by that call and the agent has not begun working.